Before choosing where to host a port-logistics planning agent, an architect wants to know whether any cloud offers the per-step status notes as a finished, non-beta feature, which might tip the decision.

Those notes are progress updates, which Claude writes between tool calls on supported models such as `claude-opus-5-6`. Their status is the same everywhere they are offered, and it is beta:

- Claude API
- Claude Platform on AWS
- Amazon Bedrock, including bedrock-runtime
- Microsoft Foundry
- Claude Models on Google Cloud, Anthropic managed
- Claude Models on Google Cloud, Google managed

Beta status therefore doesn't separate the candidates. A Messages API request sets `thinking.display` to `"updates"` and sends the `thinking-display-updates-2026-08-18` beta each time. One platform detail to plan for: on Amazon Bedrock (bedrock-runtime), the beta is sent in the `anthropic_beta` array of the request body.